**Q: Which calls does an attendee need to get into a meeting with the Zoom Meeting SDK wrapper for React Native?**

A participant join takes two calls, as laid out by the Zoom plugin in Anthropic's knowledge-work-plugins GitHub repository (`partner-built/zoom-plugin`):

```
initSDK(jwtToken)
joinMeeting(meetingNumber, password)
```

First, `initSDK` receives `jwtToken`, the Meeting SDK JWT that provides SDK authorization. Then `joinMeeting` receives the meeting number and the password. The wrapper's other token type, the ZAK token passed as `zoomAccessToken`, does not appear in this flow, since it is used with `startMeeting` for a host start. The plugin also advises generating tokens server-side only and keeping the JWT short-lived.